**Q: Do I need separate bookkeeping for history events and live events when resuming a Claude Managed Agents session, or can one structure cover both?**

One set of IDs serves both loops. In TypeScript, the history loop records and handles each processed event, and the live loop handles only IDs that the set doesn't hold yet. Here `handle` is your own function.

```ts
const seenEventIds = new Set<string>()
const stream = await client.beta.sessions.events.stream(session.id)

for await (const event of client.beta.sessions.events.list(session.id)) {
  if (!event.processed_at) continue
  seenEventIds.add(event.id)
  handle(event)
}

for await (const event of stream) {
  if (!('id' in event)) continue
  if (!seenEventIds.has(event.id)) {
    seenEventIds.add(event.id)
    handle(event)
  }
  if (event.type === 'session.status_terminated') break
  if (event.type === 'session.status_idle' && event.stop_reason.type !== 'requires_action') break
}
```

The set gates `handle(event)` and nothing else. Both `break` checks run even for IDs already seen.